A corporate trainer named Odile wants to explain one idea about giving feedback as a set of pages that LinkedIn readers flip through. She has plenty of notes and no sense of what belongs on each page. The skill `linkedin-document-carousel-outline`, part of the LinkedIn Posts Skills - Automations.app plugin on the Claude marketplace, handles this step. According to the plugin's listing, it prepares a slide-by-slide outline for a LinkedIn document post or PDF carousel, meaning a post made of several slides. The outline conveys one useful professional concept, with accessible text and evidence. That scope matches Odile's case: she has a single concept to get across. What the skill prepares is the outline, laid out slide by slide, which is the structure she was missing.